A draft runbook at a fleet-maintenance software vendor loops over every AWS region in nine accounts, filing an application in each, so that trucking clients' requests on Amazon Bedrock stop being retained. The admin who accepts terms works in another office.

The region loop can go. Access to zero data retention (ZDR) for end customers on Amazon Bedrock is requested once for each AWS account, not in every region, and when the admin is ready. There are two routes: the Amazon Bedrock console and the AWS CLI.

The AWS CLI is the route in three cases:

- The admin who can accept the terms is someone else. The CLI route yields a link to send them.
- The console doesn't let you request access.
- You have many accounts.

With nine accounts and a remote admin, this vendor matches two of the three.